**Q: Could someone paste a minimal working prefill call in Python? I learn best from running code.**

Here is one for the Claude Messages API on Claude Opus 4.5, which is deprecated on Anthropic-operated platforms. The prefill is the final `assistant` message, which Claude continues:

```python
message = anthropic.Anthropic().messages.create(
    model="claude-opus-4-5-20251101",
    max_tokens=1,
    messages=[
        {
            "role": "user",
            "content": "What is Latin for ant? (A) Apoidea, (B) Rhopalocera, (C) Formicidae",
        },
        {"role": "assistant", "content": "The answer is ("},
    ],
)
print(message)
```

Because the prefill stops just before the letter, the letter comes first. The response has `text` of `C`, one output token, and `stop_reason` of `max_tokens`, since the limit ends it after a single token. Raise `max_tokens` for any longer answer. Only Claude 4.5 and earlier models that aren't retired accept this pattern.